Omar, an Owner at a translation agency on a Claude Enterprise plan, stopped Anthropic's feature and tip emails for the team in the morning. That afternoon a translator forwards him a fresh one with the note "I thought these were finished." Omar wonders whether to flip the switch again.

One late email doesn't mean the change failed. Changes to **Email updates from Anthropic**, the setting that turns these emails on or off for an Enterprise organization's members, can take some time to take effect. After it is turned off, members may still receive an email during that time. Omar can check the switch under **Anthropic support and updates** (or **Anthropic updates**), because its position shows the current setting.

The delay works in the other direction too. When the setting is turned back on, the switch shows as on right away, but the change itself can take longer.